**Q: My OAuth library sends client credentials with HTTP Basic by default. Will that work for Sign in with Claude?**

It won't. HTTP Basic authentication isn't supported for signing in with Claude (beta). A confidential client, meaning an app with a back end, that authenticates with a secret must put it in the request body, in a field named `client_secret`. Change your library's configuration so that the secret travels there.

The `client_secret` field takes the place of two others, `client_assertion_type` and `client_assertion`. Those belong to the alternative method, in which the back end sends a signed JWT called a client assertion. When you use a secret, leave both out and send `client_secret` where they would have gone.